Revenue synergies, eliminating a competitor and scale are the reasons a company in the same space might buy a target and gain market share; such a buyer is a direct competitor. Product extension, cross-sell and new market entry motivate a company from a neighboring market that could expand into the target's space, which makes it an adjacent player. These are two of four strategic acquirer categories, the other two being vertical integrators and platform builders, used by the buyer-list skill in Anthropic's Investment Banking plugin (anthropics/financial-services).